**`chatTabEnabled` (deprecated)**

`chatTabEnabled` ("Allow Chat", boolean, since 1.13576.0) enables Chat for quick questions and drafting in Claude Desktop on 3P (third-party deployments). It is deprecated in favor of `desktopHome` and accepted until December 17, 2026. If it is still present after that date, releases that follow 4.4212 and its hot fixes ignore it, while earlier releases go on reading it. On the releases that ignore it, people who had only Code get the Claude tab too unless `desktopHome` is `off`. A device profile holding nothing but settings past their deprecation date has no effect there, as if it were not installed.